The `matter-workspace` skill in the regulatory-legal plugin of Anthropic's claude-for-legal repository instructs Claude to begin by reading the practice-level CLAUDE.md, the practice profile. If `Enabled` under `## Matter workspaces` is `✗`, the skill does not run. Claude is told to explain that workspaces are off and not to raise an error, because the disabled state is the expected one for in-house users. Users who actually work across multiple clients are pointed to this command and told to select a private-practice setting:

```
/regulatory-legal:cold-start-interview --redo
```